**Lab exercise: one request, two delivery modes (Anthropic C# SDK)**

**Goal.** Send the same prompt to the Claude API twice from C#, first waiting for the whole response and then receiving it in pieces.

**Part A: build the request.** Import the two SDK namespaces, create the client, and describe the request with a token limit, a user message and a model.

```csharp
using System;
using Anthropic;
using Anthropic.Models.Messages;

AnthropicClient client = new();

MessageCreateParams parameters = new()
{
    MaxTokens = 1024,
    Messages = [new UserMessageParam { Content = "Describe how tides work." }],
    Model = Model.ClaudeOpus5_6,
};
```

**Part B: wait for the full message.**

```csharp
var reply = await client.Messages.Create(parameters);
Console.WriteLine(reply);
```

**Part C: stream it.**

```csharp
await foreach (var chunk in client.Messages.CreateStreaming(parameters))
{
    Console.WriteLine(chunk);
}
```

**Review questions**

1. *What changed in the request between B and C?* Nothing. Both methods accept a `MessageCreateParams` object.
2. *Why does C use `await foreach`?* Streaming methods in the C# SDK return `IAsyncEnumerable`, a sequence whose items are consumed asynchronously.
3. *What does streaming gain?* The response arrives as chunks, and the program can handle each chunk the moment it arrives, without waiting for the complete response.
4. *What formats lie underneath?* Streaming methods generally correspond to SSE (server-sent events) or JSONL (JSON Lines) responses.
5. *How do you spot a streaming method in the SDK?* Its name ends in `Streaming`. That holds even for a method that has no non-streaming counterpart.